**How to fill the gap in a nightly maintenance export before a diagnosis**

Claude for Manufacturing's `breakdown-diagnosis` skill can work without a connector to the plant's computerized maintenance management system (CMMS), in which case it reads an export of maintenance data. The skill names freshness as the thing that actually changes in this mode. Exports typically referred to here run nightly, while a breakdown is a real-time event, so the newest and often most relevant tickets on a machine that has just stopped have not reached the data. The skill directs Claude to say this openly and not to present the history as current.

Three mitigations are built in, and the skill says any one of them recovers most of the value:

1. **Trigger an on-demand export.** The technician runs a fresh export before starting the diagnosis.
2. **Paste or upload work orders.** The technician supplies the work orders for the asset that is down.
3. **Describe recent work in conversation.** A spoken account counts, and the skill gives its own example: "We were in there last Tuesday for the same thing" is real evidence.

One step still needs an extra question. The skill drafts a change to the preventive maintenance (PM) interval that would stop the failure recurring. With no live CMMS connector, this PM adjustment step degrades to a recommendation that first asks what the current interval is, so it helps to have that figure ready. The step is not dropped; it stays in the skill whether or not a connector is live.